Food truck owners ask one question before choosing a city for the day: what is it like outside there right now? The developer of their fleet app wants an agent that can answer it and has no shell, file or web access.

Claude Managed Agents (beta, header `managed-agents-2026-04-01`) handles this with a single custom tool, an operation that the app's own code runs. In Python:

```python
agent = client.beta.agents.create(
    name="Weather Agent",
    model="claude-opus-5-6",
    tools=[
        {
            "type": "custom",
            "name": "get_weather",
            "description": "Get current weather for a location",
            "input_schema": {
                "type": "object",
                "properties": {
                    "location": {"type": "string", "description": "City name"},
                },
                "required": ["location"],
            },
        },
    ],
)
```

Built-in tools such as `bash` and `web_search` come from the `agent_toolset_20260401` entry. This `tools` list omits it, so `get_weather` is all the agent has. The fleet app fetches the conditions for the requested `location` and returns them to the session.